**Q: If Claude Code updates or restarts while a background session is halfway through a long command, do I lose that work? I'm on Windows, if it matters.**

Claude Code 2.1.196 improved reliability for exactly this case. Long-running commands and workflows in background sessions survive the session's process being stopped, restarted or updated. Windows is included: there, background shells are handed off instead of being killed. The release also dealt with daemon restarts. Background agent workers killed by a daemon restart are automatically resumed from where they left off, and this happens the next time the agents view opens.